**Resending a tool result**

A tool result, such as a `user.custom_tool_result` event, answers an open tool call in a Claude Managed Agents (beta) session with async tools. If the request that sends it fails with a network error, a 429, or a 5xx status, the client should send the result again. The call keeps waiting until it has a result. Retrying is safe for the call, because a second result has no effect on it.